An allowlist in an `mcp_toolset` takes two steps: set `"enabled": false` in `default_config`, then turn on each wanted tool by name in `configs`. The `mcp_toolset` is the `tools` entry that the Claude Messages API's beta MCP connector uses to configure the tools of a remote Model Context Protocol (MCP) server.

```json
{
  "type": "mcp_toolset",
  "mcp_server_name": "google-calendar-mcp",
  "default_config": {"enabled": false},
  "configs": {
    "search_events": {"enabled": true},
    "create_event": {"enabled": true}
  }
}
```

With this object, `search_events` and `create_event` are enabled. Any other tool on `google-calendar-mcp` takes the default and remains disabled.